**The DeepEval plugin for Claude**

DeepEval is a plugin in the Claude marketplace, listed at claude.com/marketplace/plugins/deepeval with an "Add to Claude" button. The listing sums it up in one sentence: "Skills for adding DeepEval evaluations, tracing, datasets, Confident AI reports, and iterative improvement loops to AI applications." The plugin is therefore aimed at people who build AI applications, and it covers five kinds of additions to those applications: evaluations, tracing, datasets, reports in Confident AI, and loops of repeated improvement.

Three skills come with the plugin. Their names are `deepeval`, `deepeval-otel` and `deepeval-tracing`. Each skill's description on the listing first says what the skill does and then gives a TRIGGER condition, which states the kind of user request that is meant to bring the skill into use.

The skill that shares the plugin's name, `deepeval`, handles evaluation. Its description reads "DeepEval evaluation workflow for AI agents and LLM applications," where LLM stands for large language model. The trigger is a user who wants to evaluate or improve a system of one of these types:

- an AI agent
- a tool-using workflow
- a multi-turn chatbot
- a RAG (retrieval-augmented generation) pipeline
- an LLM app

The trigger names both evaluating and improving, so a request to make a multi-turn chatbot better falls within the skill's stated scope just as a request to evaluate it does. The remaining two skills, `deepeval-otel` and `deepeval-tracing`, are concerned with traces.